Astronomers at a university observatory keep their telescope calibration scripts on GitHub, and a research engineer wants a Claude agent, set up from Go, that can work with those repositories. Claude Managed Agents (`client.Beta` in the Go SDK) connects to GitHub's MCP server, a remote server that provides tools, in two steps inside `client.Beta.Agents.New`. First the server is declared, then its tools are added by repeating the declared name:

```go
MCPServers: []anthropic.BetaManagedAgentsURLMCPServerParams{{
    Name: "github",
    URL:  "https://api.githubcopilot.com/mcp/",
}},
Tools: []anthropic.BetaAgentNewParamsToolUnion{{
    OfMCPToolset: &anthropic.BetaManagedAgentsMCPToolsetParams{
        MCPServerName: "github",
    },
}},
```

The string `"github"` appears twice on purpose: `Name` labels the server, and `MCPServerName` refers back to that label. No GitHub token appears in either place. The engineer stores it in a vault, which holds credentials, and attaches the vault with `VaultIDs` when creating a session.